## OTLP headers helper script

The **OTLP headers helper script** is set in the Enterprise Admin Console and installed on each developer's computer. Its headers go with the OpenTelemetry data from every Claude Code session that sends to the organization's collector, including sessions that don't use the organization's connection. If the headers include an `Authorization` header, it replaces the token reused under **Reuse the inference credential**. The script runs only on a computer that accepts the organization's commands.